**Q: I'm curious how this works under the hood. How does clicking something in my browser end up launching Claude Code in a terminal?**

It works much like a `mailto:` link opening your email client. The `claude-cli://` prefix is a custom URL scheme that Claude Code registers with your operating system, and URLs that use it are called deep links. A click goes through these steps:

1. Your browser or app hands the URL to the operating system.
2. The operating system recognizes `claude-cli://` and starts Claude Code on your machine.
3. A new terminal window opens with Claude Code running in the directory the link specified, and the link's prompt text is already in the input box.
4. You read the prompt, change it if you like, and press Enter to send it.

Registration requires first sending a prompt in an interactive Claude Code session on that machine.